# Deploying a Claude Enterprise MCP tunnel in a restricted network

Network restrictions affect four separate parts of a Docker Compose MCP tunnel deployment: the firewall rules, the order of setup, the choice of certificates, and the place the release is kept.

The minimum that a firewall must allow is DNS and outbound TCP 443 to the required hostnames. Tight egress does not change what the host needs. It is still a Linux machine or VM with Docker Compose 2.24 or later, cosign 3 or later and OpenSSL 3, operated from bash or zsh by a user with Docker access and `sudo`. Kubernetes environments use Helm instead.

Where the network has a forward proxy, setting it up precedes the install. That work is skipped when it was already done for this install or when adding a host. Images built for a forward proxy are tied to a release: if they were built on one other than the release being verified, they are built again. An organization with an IP allowlist also needs an Owner to add the egress address of the deployment or of its forward proxy.

Blocking `api.anthropic.com` changes who creates the certificates. The stack's own proxy, `mcp-proxy`, needs a server certificate from a certificate authority (CA) that the tunnel trusts. A deployment without access to that hostname, or one that can't have a setup token, uses a CA that you create, with its key in the deployment. When the key must stay out, you create a dedicated CA and issue and renew the server certificate yourself.

A private registry comes last. After cosign verifies the Helm chart and both images, the release is copied to the private registry and deployed by the verified digests.